**Q: Claude Code can install dependencies and refactor my project, so it must have a built-in tool for each of those, yes?**

It doesn't. Claude Code notably lacks specialized tools like "refactor code," "install dependencies," "Run Tests" or "Create Migration." What it has are generic tools: `bash` runs any command, `read` reads any file, `write` creates any file, `edit` modifies files, `glob` finds files and `grep` searches file contents.

Claude figures out how to use those basic tools to accomplish the complex tasks you mention. Because the tools are abstract instead of bound to one job each, Claude Code can handle countless programming scenarios that its developers never explicitly planned for. The same principle applies when you design tools for your own agent on the Claude API.